Confirming the `/web-setup` prompt in the Claude Code CLI sends your GitHub CLI (`gh`) token to Anthropic. Anthropic keeps the token encrypted with your claude.ai account, and your Claude Code cloud sessions rely on it for GitHub access until it expires or you remove it. From then on, any cloud session you start yourself can reach every repository the token can reach, and the Claude GitHub App isn't needed for that access.